**Okay, the Hello World Zoom App from the Zoom plugin is running. I've built web apps for years but not for Zoom. What does the quick start recommend tackling after this?**

It suggests three next steps. The first is adding In-Client OAuth, which the quick start recommends for seamless re-authorization and covers in `in-client-oauth.md`. The second is adding the Layers API for immersive experiences, covered in `layers-immersive.md`. The third is reviewing security headers for Zoom Marketplace approval. On that last point, the example's `server.js` already sets four headers under a comment marking them as required for Marketplace approval: `Strict-Transport-Security`, `X-Content-Type-Options`, `Content-Security-Policy` and `Referrer-Policy`. The quick start is part of the Zoom plugin's zoom-apps-sdk skill in the anthropics/knowledge-work-plugins repository.